# Four responses that change the next request on a message thread

On the Claude Messages API, a message thread (beta, header `message-threads-2026-08-12` on every request) keeps a conversation on the server for a short time. The first request, a create request, sends everything with `"thread": {"type": "create"}`. Each later continue request sends only the new messages and names the previous response `id`. A loop written by hand has to inspect each response before it builds the next request, because some outcomes need different handling.

**A paused turn.** When Claude stops with `pause_turn`, the turn is unfinished. The loop resumes it from the paused response's `id` and sends no messages:

```json
{
  "thread": {"type": "continue", "previous_message_id": "<paused response id>"},
  "messages": []
}
```

A new `user` message must wait until the pause is over. Should this request return a 404, the loop replays the full conversation in a new create request, and the paused response belongs in that replay.

**A refusal.** With `stop_reason: "refusal"`, the thread should go no further. The loop opens a new thread in which the turn that led to the refusal is dropped or rephrased. The SDK's thread helper does this without extra code.

**A schema failure.** When output never matches its schema, the response ends with `stop_reason: "schema_enforcement_failed"`. The API might not store that response, although the SDK's thread helper can keep it.

**A schema failure on a stream.** The same problem can arrive as an `error` event. In either form, a hand-written loop that uses a schema or strict tools leaves the response out of its own history and starts a new thread without it immediately. It does not send a continue request and wait for a 404 to reveal that the turn is missing.